**The token economics of a turn with interleaved thinking**

A turn in a Claude agent can span many requests. Claude calls a tool, the application returns the result, and the cycle repeats until Claude answers. Without interleaved thinking, Claude thinks once, at the start of the turn. With it, Claude can think again after each result, and the additional thinking affects billing, limits and caching.

Billing follows the life of a round of thinking. The round is first billed as output. From then until the turn ends, it is billed as input. Thinking that follows the first of several tool results is therefore paid for as output once and then carried as input through the rest of that turn.

The output limit works at a smaller scale than the turn. `max_tokens` is applied to each request separately, so a loop of five requests meets the limit five times and is never bounded by it as a whole. The control that addresses the whole turn is a task budget, which gives Claude a target for the turn.

Caching becomes more sensitive to edits. Because more thinking blocks sit between the tool results, an application that drops or clears one of them invalidates more of the cache.

On most supported models, interleaved thinking comes as part of adaptive thinking. Extended thinking is deprecated, and interleaving under it requires a beta. Claude Opus 4.5 and Claude Haiku 4.5 interleave only through that combination: extended thinking plus the `interleaved-thinking-2025-05-14` header on the Messages API.